An older prompt that ends with "think step by step" can lose that line when it moves to a Claude API setup where Claude reasons before replying. Test the prompt without it. Should the results lack depth, increase effort (the control over tokens spent on the full response) before touching the wording, and only then guide the reasoning through the prompt. The line is unnecessary at the start because the thinking feature does that work already.